**Q: I'm new to these plugins. When Claude hooks up to Paddle, what tools does it get, and how many are there?**

The Paddle MCP server listed on the Claude marketplace provides four tools. A tool is a named operation that an agent can call on the server. Their exact names are:

- `execute`
- `report_missing_tool`
- `search`
- `show_metrics_chart`

The server is remote and hosted, and an agent reaches these four tools by connecting to it over HTTPS. According to the Paddle listing, a connected agent can read Paddle account data and take actions across pricing, billing, and integration workflows.